When Claude chooses whether to consult a skill, it bases the decision on the skill's description. That is how Anthropic's skill-creator skill, published in the claude-plugins-official repository on GitHub, explains skill triggering, speaking of Claude generally rather than of one model version. Claude encounters the description alongside the skill's name, and the two appear together as an entry in a list called `available_skills`.